Analysts at a market-research firm have a habit: they delete finished agent sessions, then ask ops to pull charts from the leftover storage whenever someone needs one. An upgrade of the agent stack is planned for Friday.

That habit depends on older behavior. Some earlier releases of self-hosted Claude Managed Agents on Kubernetes keep the volumes of deleted sessions, the per-session storage that holds `/workspace`. Upgrading from one of those releases permanently deletes these volumes. The ops team must copy out any files it needs first, before running the upgrade.

Afterward the leftover storage can't be relied on. In the current release, deleting a session also frees its volume, usually within 20 minutes, so the analysts need to save their charts elsewhere before they delete a session.